# Timeline: the life of the data in one Claude message thread

This timeline follows a research agent that uses message threads, a beta feature of the Claude Messages API that keeps a conversation on the server so that later turns send only new messages. The terms described here cover `/v1/messages` requests that include `thread`.

**14:00, creation.** The agent sends its full conversation, `system` and `tools` with `"thread": {"type": "create"}`. The API now holds the conversation (including Claude's reply), the system prompt and the tools. All three sit in memory, encrypted under a key that the server manages.

**14:00 to 14:25, use.** Each continue request adds new messages and returns a new response `id` for the next turn. At no point are the thread's contents written to durable storage.

**14:25, last use.** The agent finishes its final turn. The deletion limit is measured from this moment, not from creation.

**15:25 at the latest, deletion.** The contents are gone no more than 1 hour after the last use. One hour is an upper bound, so an agent should not count on the thread lasting the full period. When the API can no longer continue a thread, a continue request returns a 404 error with the code `thread_not_found`, and the client replays the full conversation in a new create request.

**Classification.** Memory-only storage and a short lifetime do not change how the feature is categorized. Claude Platform marks message threads "Not eligible" for zero data retention (ZDR) and "Not eligible" for HIPAA. Organizations that have HIPAA readiness enabled cannot use threads.